At the end of every season, Luca has the same chores at his vintage clothing shop: find the old items, fix a few descriptions, add new arrivals with photos, and change the status of many items at once. His store runs on Shopify, and he wants to know whether Claude has tools for the catalog.

The Shopify plugin for Claude lists five product tools in the Claude marketplace: `search_products`, `get-product`, `create-product`, `update-product` and `bulk-update-product-status`. It also includes `upload-image`.

Going by the names, Luca's hunt for old items matches `search_products` and `get-product`, his edits match `update-product`, his new arrivals match `create-product`, his photos match `upload-image`, and the mass status change matches `bulk-update-product-status`. The spelling differs within the group: `search_products` uses an underscore, while the other five names use hyphens.